**Leave the `wag` credential and its vault alone when stopping access**

The `wag` credential and the vault that holds it both stay in place while you stop an agent's access under a workload authorization grant (beta) in self-hosted Claude Managed Agents. Deleting or archiving either one causes running sessions to call the MCP server with another credential, or with none. Stopping access starts elsewhere, by removing the MCP server's entries and toolsets from the agent and its subagents.